**30 seconds, exit code `0`, one JSON object**

Whenever a managed MCP server connects or refreshes its sign-in in the background, Claude Desktop may need an OAuth client secret from a program on the device, and it runs that program on every such occasion. The program has 30 seconds to finish with exit code `0`, and its stdout must be a single JSON object:

```json
{"clientSecret": "…"}
```

This program is the script whose full path is entered in **Client secret helper script**.